For a DMCA notice, response triage, or a §512(g) counter-notice, Claude for Legal provides the command `/ip-legal:takedown`. For writing a cease-and-desist letter, or for triaging one that has arrived from someone else, it provides `/ip-legal:cease-desist`. The two commands sit in ip-legal, Anthropic's intellectual property plugin in anthropics/claude-for-legal, and a lawyer is expected to review and verify their output before anything is sent.